`requirement_cited` is the field that gates the chain in the NCR contract of Anthropic's claude-for-manufacturing plugin. It names the requirement that a nonconformance report (NCR) was written against and is required to proceed. Its value is an object with five keys, and it may be null only when `requirement_not_locatable` is true. The contract's example:

```yaml
requirement_cited:
  source: "customer drawing"
  document: "4471-B-drawing.pdf"
  locator: "p2, datum B, 4x mounting holes"
  characteristic: "true position"
  stated_value: "0.002 in max"
```